# Code review: Python MCP client using a client secret

**Change under review:** a deployment worker connects to a Model Context Protocol (MCP) server with the OAuth Client Credentials extension (application-level authentication, no user login), using the official MCP Python SDK.

```python
import httpx2

from mcp import Client
from mcp.client.auth.extensions.client_credentials import (
    ClientCredentialsOAuthProvider,
)
from mcp.client.streamable_http import streamable_http_client


class InMemoryTokenStorage:
    def __init__(self) -> None:
        self.tokens = None

    async def get_tokens(self):
        return self.tokens

    async def set_tokens(self, tokens) -> None:
        self.tokens = tokens


provider = ClientCredentialsOAuthProvider(
    server_url="https://mcp.example.com/mcp",
    storage=InMemoryTokenStorage(),
    client_id="my-service",
    client_secret="s3cr3t",
    scope="read write",
    issuer="https://auth.example.com",
)


async def main() -> None:
    async with httpx2.AsyncClient(auth=provider) as http_client:
        transport = streamable_http_client(
            "https://mcp.example.com/mcp",
            http_client=http_client,
        )
        async with Client(transport) as client:
            tools = await client.list_tools()
```

**Change requested: the storage class is incomplete.** The object passed as `storage` implements four async methods, and this one has two. Add `get_client_info` and `set_client_info`, and type the class with `OAuthToken` and `OAuthClientInformationFull` from `mcp.shared.auth`.

**Change requested: the secret is in the code.** Client secrets are long-lived, and whoever obtains this one can silently authenticate as the worker until it is rotated. Move it to a secrets manager.

**Approved: the provider.** `ClientCredentialsOAuthProvider` from `mcp.client.auth.extensions.client_credentials` is the Python class for a client ID and secret, and the arguments `server_url`, `storage`, `client_id`, `client_secret`, `scope` and `issuer` are right.

**Approved, please keep: `issuer`.** It pins the authorization server that provisioned these credentials. If the MCP server advertises a different authorization server, the client refuses to send the credentials there. The TypeScript providers express the same pin as `expectedIssuer`.

**Approved: the wiring.** The provider attaches to `httpx2.AsyncClient` through `auth=provider`, the HTTP client is handed to `streamable_http_client` as `http_client`, and `Client(transport)` opens the session in which `list_tools()` runs.